**Zoom MCP server: when the zoom-mcp skill reaches for it**

The Zoom MCP server is the tool surface that the zoom-mcp skill turns to for post-meeting content. That skill belongs to the partner-built Zoom plugin for Claude, kept in Anthropic's knowledge-work-plugins repository on GitHub. Its transcript-retrieval example names three goals that call for the server: searching meeting content, retrieving assets linked to a meeting, and fetching recording-oriented resources once a meeting has ended.